**Two internal Go module hosts, neither public. What's the recipe for a restricted agent sandbox?**

It has two parts in a Claude Managed Agents cloud environment (beta) with `limited` networking. First, list both module hosts in `allowed_hosts`, plus any other host that stores the modules' code. In the Python SDK:

```python
environment = client.beta.environments.create(
    name="go-internal",
    config={
        "type": "cloud",
        "networking": {
            "type": "limited",
            "allowed_hosts": ["go.example.com", "mods.example.com"],
            "allow_package_managers": True,
        },
    },
)
```

Second, have the agent set `GOPRIVATE` before it fetches anything from those hosts, and repeat this in every session. Commas separate multiple hosts:

```bash
go env -w GOPRIVATE=go.example.com,mods.example.com
```

`GOPRIVATE` stops Go from verifying those modules against the `sum.golang.org` checksum service, so list only hosts that you trust.